Research IT teams can limit which hosts a group's Claude Science install may reach, because remote dispatch targets pass through the product's human-approval broker, the same component that approves code execution and file access. This governs how the agent reaches a high-performance computing cluster or GPU hosts. Within a session, Claude Science can send a job to a user-supplied serverless GPU account, to an SSH host, or to a SLURM cluster, writing the SLURM batch directives automatically.